**Adding per-command limits inside a Claude Code container**

Running Claude Code in a container isolates the whole development environment, and you can still restrict individual shell commands within it by turning on Claude Code's built-in Bash sandbox as a second layer. One condition applies when the container is unprivileged: the nested sandbox needs an extra setting. The error associated with this situation is `Can't mount proc on /newroot/proc`, and the setting explained under that error is `enableWeakerNestedSandbox`.